Leaving `thinking:` out of a `$client->messages->create()` call in the Anthropic PHP SDK has different results depending on the Claude model. With Opus 4.7 or Opus 4.8, the absence of the argument means that no thinking happens. With Claude Opus 5, the same code behaves as though `['type' => 'adaptive']` had been passed, so the model dynamically chooses its own thinking. An application migrated from Opus 4.8 to Claude Opus 5 therefore gets adaptive thinking without adding the argument.